**Q: A teammate told me that a custom certificate authority only shows up on an Anthropic federation issuer when the key endpoint URL is given explicitly. Is discovery mode really left without one?**

Your teammate is mistaken. In the Anthropic Terraform provider's `anthropic_federation_issuer` data source, both `jwks.discovery` and `jwks.explicit_url` have a `ca_cert_pem` attribute. In each place it is a read-only String containing an optional custom CA, in PEM format, for TLS verification of the JWKS fetch, meaning the request that retrieves the issuer's JSON Web Key Set of signing keys.

The mode that has no such attribute is `jwks.inline`, whose only field is `keys`, the inline JWK objects.